A chief operating officer at a growing fintech has heard that custom setups from vendors can take months. Before a call with Parcha, he wants to know what results have been reported for its product.

Anthropic's case study on Parcha describes the outcome of adopting the Claude Agent SDK. Compliance processes that previously required months of custom development now deploy rapidly with institution-specific configurations. Because the product adapts dynamically to each customer's unique due diligence process, the checks an institution runs on its own clients, Parcha can serve more types of customers in a more self-serve way.

For Parcha's clients, the case study states three benefits: faster onboarding, stronger security, and the ability to innovate without regulatory friction. These are the case study's claims, so he plans to use the call to ask how each would apply to his company.